**What's actually in the file when I export my data from Claude? I uploaded a lot of PDFs and I'm hoping they come back too.**

The PDFs won't be there, because a Claude data export leaves out the original files you uploaded. For an individual account on Free, Pro, Max, or Ultra, the export contains:

- your conversation data
- the user data for your account
- any voice recordings you've shared with Anthropic
- your saved monthly recaps, with some exceptions

Artifacts are listed as links, a change that is still rolling out, so your export may still include their contents until it reaches you. Your saved Personal Finance dashboard isn't included yet.